**Safety Case and Transcript storage** sets the bucket where Anthropic sends a workspace's Safety Cases and Transcripts (readable copies of prompts and responses) under Enterprise Frontier Safeguards (EFS, in beta). If the Claude workspace also uses **Sealed Safety Data storage**, which holds encrypted prompts, responses and model reasoning, select the same bucket for both. A different bucket might not receive Transcripts and Safety Cases, even if the save succeeds.